`/office/manifest-fedstart.xml` is the fixed path at which an agency's Claude for Government host serves the manifest for Claude for Microsoft 365, an Office add-in in early access. The manifest is the XML file that tells Office where to load the add-in from.

```text
https://<claude-for-government-host>/office/manifest-fedstart.xml
```

The administrator opens this address in a browser, saves the file, opens it, and checks that the `SourceLocation` line names the Claude for Government host. If it doesn't, or if the administrator is unsure of the host, the Anthropic representative is the contact.